Seven real-world scenarios served as a behavior check in one of the migrations Anthropic described in July 2026. A small script written by Claude ran them on the original Python code and on its TypeScript port, and the outputs were compared with a diff. A dedicated fix agent took each failing scenario, with the loop continuing until none of the seven failed. The migration belonged to Mike Krieger, who co-leads Anthropic Labs.